**The `sub` in this Claude Managed Agents token is a long `wimse://` string. I expected a user ID. What does it represent?**

It identifies the agent. In a workload authorization grant, the short-lived JWT that Anthropic sends your OAuth server for Claude Managed Agents (beta, available by request), Anthropic builds `sub` from two other claims, `tenant` and `agent_id`:

```json
{
  "sub": "wimse://identity.anthropic.com/issuers/iss_abcdefghijklmnopqrstuv/agent/agent_011CYm1BLqPXpQRk5khsSXrs"
}
```

Here the tenant is `iss_abcdefghijklmnopqrstuv` and the agent ID is `agent_011CYm1BLqPXpQRk5khsSXrs`. When your server needs to identify an agent, use `iss` and `sub` in combination.